Saying what an Agent Skill does is only half of what its summary must cover; the text also has to say when Claude should use the Skill. Authors get up to 1,024 characters for both points. Leaving the text blank is not permitted, and XML tags must stay out of it. That summary belongs in the `description` field, which sits beside `name` in the YAML frontmatter of `SKILL.md`, the file that every Skill requires:

```yaml
---
name: your-skill-name
description: Brief description of what this Skill does and when to use it
---
```